A script that lists Managed Agents deployment runs and moves from the Claude API to Claude Platform on AWS or to Google Cloud (Anthropic managed) has to change its host and credentials, yet two of its headers carry over untouched. One gives the API version, `2026-10-21`, in `anthropic-version`. The other gives the beta, `managed-agents-2026-04-01`, in `anthropic-beta`. Anthropic's curl examples for all three platforms include both when calling `GET /v1/deployment_runs`, the beta List Deployment Runs endpoint.